**`incident.log` before a server restart**

The `incident.log` file preserves the logs of self-hosted Claude Managed Agents before the restart that replaces the server API key. That restart erases them, and you need them to check for misuse.

```bash
# Kubernetes
kubectl -n cma-server logs -l anthropic.com/role=server --prefix --tail=-1 > incident.log

# Docker Compose, in the running release's directory
docker compose logs --no-color > incident.log
```

In case someone used the publicly known sample key, revoke any environment key that you don't recognize, and check your agents and vault credentials for changes.